**Pairing session: giving an existing colleague access to a workspace**

Two engineers at a company with a Claude Console organization were scripting a change through the Claude Admin API in Python. A colleague already belonged to the organization and needed to join one more workspace.

"Our default client picks up the Admin API key from `ANTHROPIC_API_KEY`," the newer engineer said. "I ran `client.organization.retrieve()` and got our `id` and `name` back. Can I add her the same way?"

Her partner said that adding a member is one of the calls sent with an `org:admin` access token in `ANTHROPIC_AUTH_TOKEN`. He told her to unset the key variable first. With both variables present, he explained, the SDK sends the API key, and so does the `ant` CLI.

"I only have her email address," she said next. He pointed out that the organization's member list pairs each `email` with an `id` and a `role`, which gives the user ID that the workspace call requires. They wrote this:

```python
import anthropic

client = anthropic.Anthropic()
workspace = "wrkspc_01JwQvzr7rXLA5AGx3HKfFUJ"

for user in client.organization.users.list(limit=10):
    if user.email == "user@example.com":
        client.organization.workspaces.members.add(
            workspace,
            user_id=user.id,
            workspace_role="workspace_developer",
        )
        break

for member in client.organization.workspaces.members.list(workspace, limit=10):
    print(f"{member.user_id}: {member.workspace_role}")
```

She asked what the second loop was for. It lists the workspace's members with their `user_id` and `workspace_role`, he answered, so they could see the colleague's entry with `workspace_developer` beside it.